An interrupted job leaves Claude needing three pieces of information: which work is meant, what it printed since the last report, and that no verdict exists. With async tools on the Claude Messages API, where a slow call is answered as `running` and completed later, one block carries all three. It opens with the identifier, continues with unsent output, and finishes with `This tool call was stopped before it finished. Its outcome is unknown.` That block is the `failed` result:

```json
{
  "type": "tool_result",
  "tool_use_id": "toolu_07",
  "content": "Job 8: compiled 40 files. This tool call was stopped before it finished. Its outcome is unknown.",
  "status": "failed"
}
```